**Approvals for risky actions**

Approvals for risky actions are a Claude Managed Agents (beta) control that serves against two separate risks. Against untrusted input steering the agent, approvals work alongside the smallest tool set and the practice of keeping untrusted input away from powerful tools. Against code in the sandbox using a credential, they work alongside credentials in vaults and limited networking. Like the other security settings, they lower risk without removing it.